A startup founder keeps asking Claude for rough working versions of ideas. They are more than a request and less than a finished product, and he lacks a word for them when talking to his team.

Kevin Martin's claude.com article "How the Claude Code team uses Artifacts" (December 16, 2026) supplies one. It reports that the user research (UXR) team calls the half-finished work Claude makes between the inputs and the outputs "midputs." In software development, the input is often an idea or hypothesis, the midput is a prototype artifact (an artifact is anything Claude makes for you), and the output is a formal CR, assuming the prototype holds up.

The article places midputs among ephemeral artifacts, those useful for a short period and not maintained. The founder's rough versions sit at that middle step, where a prototype helps a team test an idea.